**Messages 6 to 8 and their thinking blocks**

Messages 1 to 5 go out to be summarized, and the chat gains messages 6 to 8 before the summary returns. After the swap, the history is the compaction block followed by 6, 7 and 8. If these three contain thinking blocks that get sent back to a Claude model with preserved thinking, their validity is conditional: it lasts only while the conditions for kept thinking are met. Background compaction, a beta of the Messages API enabled with `compact-2026-09-04`, treats such late arrivals as kept turns.